**Reading the output: two reports from the `claude-api` skill**

Two subcommands of the `claude-api` skill in Claude Code end in a report. One report recommends changes, and the other records changes already made.

| | `managed-agents-secure` | `preserved-thinking-migration` |
| --- | --- | --- |
| Subject | An agent on Claude Managed Agents (beta) | Code that builds Messages API requests |
| Changes anything? | No | Yes, in its Fix step |
| Report contents | Settings to change, questions for you, what went unread | Causes, changes made, counts before and after |

**The security report is a work list.** `/claude-api managed-agents-secure` compares an agent with the guide "Secure your Managed Agents deployment" and modifies nothing. Every setting that it flags comes with a recommended value, and applying it is a separate job. The report also collects the questions that only you can answer and states what the skill did not read. Unless told otherwise, the skill looks through the current folder's files for strings resembling a secret key, and it lists just the names of files that match.

**The thinking report is a record.** Preserved thinking keeps a `thinking` block valid only while the prefix (the `system` prompt, `tools`, and earlier messages) is unchanged. `/claude-api preserved-thinking-migration` replaces each edit to that prefix with the matching pattern from "Change tools or instructions without failing the prefix check", and it measures again after every replacement. Its fifth and last step, Report, summarizes each cause, the change made for it, and the before and after counts. A project with an eval gets one more comparison: scores and token usage with dropped `thinking` blocks set against those without. The measurements behind this report come from billed requests that you approve first.